The cache key in the Model Context Protocol (MCP), specification version 2026-07-28, identifies a cached response by two things: the request method and the request parameters that affect the result. For `resources/read`, the `uri` is such a parameter; for a paginated list request, the `cursor` is. A client MUST NOT answer a request from its cache when that request's method or parameters differ from those of the request that originally produced the stored response.